"I never added this bot to the default workspace, so why does it show up as a member?" Helen, who administers her university lab's organization, asked this after a lookup returned a record she didn't expect.

She had called the Claude API's Get Service Account Workspace Member endpoint (`GET /v1/organizations/workspaces/{workspace_id}/service_accounts/{service_account_id}`), and the result was normal. The default workspace is handled specially: if a service account has no explicit membership there, the endpoint returns its implicit membership, marked `implicit: true`. If the account was explicitly added, the endpoint returns that membership with the role it was assigned.

So when Helen queries the default workspace, `implicit: true` tells her that no explicit membership exists for that account. The request requires an OAuth access token with the `org:admin` scope, not an Admin API key.